**Q: I pass `{ hd: true }` when starting video in my Zoom Video SDK web app, but it never goes above 360p. What am I missing?**

The Video SDK web troubleshooting guide in the Zoom plugin for Claude (in the anthropics/knowledge-work-plugins repository) names three possible causes: `SharedArrayBuffer` is not available on the page, the browser doesn't support HD, or network conditions are holding the quality down. Its recommended pattern is to ask the media stream whether HD is supported, request HD only when `stream.isSupportHDVideo()` returns true, and otherwise start ordinary video:

```javascript
if (stream.isSupportHDVideo()) {
  await stream.startVideo({ hd: true });
} else {
  console.warn('HD not supported');
  await stream.startVideo();
}
```

Here `stream` is the object returned by `client.getMediaStream()`, which must be called after `join()` has completed.